Provisioning an instance, running a graph algorithm or a GQL query, managing a backup or a firewall rule, and checking metrics or billing can all be requested in natural language from Claude. This is the claim made by the Claude marketplace listing for Ultipa, a Model Context Protocol (MCP) server for Ultipa Cloud and self-managed Ultipa GQLDB instances.